**Why workload recommendations need testing**

Each agent workload has peculiarities that no general summary can reflect. A suggestion to use memory (notes persisted across sessions), tool-result clearing (dropping old, re-fetchable tool output) or compaction (summarizing the conversation) therefore tells you only which Claude API feature to try first. Whether it helps has to be established by running your own agent. This is how the workload table in the Claude Cookbook's context engineering notebook is meant to be read: as a list of hypotheses awaiting a test.